**Porting a raw HTTP script from api.anthropic.com**

*My script posts JSON with an `x-api-key` header. For Claude Models on Google Cloud (Anthropic managed), do I keep that header and only change the host?*

No, the credential changes too. Claude Models on Google Cloud (Anthropic managed), the Claude API run by Anthropic and reached through your Google Cloud project, expects a Google OAuth 2.0 access token on every request. Send it in an `Authorization: Bearer` header and drop `x-api-key`. The token carries the scope `https://www.googleapis.com/auth/cloud-platform`.

On a machine with the gcloud CLI, this command prints a token from Application Default Credentials:

```bash
gcloud auth application-default print-access-token
```

These tokens are short-lived, so have the script generate a new one when it needs it instead of storing it.